Paying $4 rather than $5 per million input tokens, and $20 rather than $25 per million output tokens, does not mean giving up Claude Opus 5's tokenizer, feature set, 1M context or 128K output. Those lower Claude Platform rates, along with $0.20 cache reads, belong to Claude Opus 5.5, the previous Opus, which remains served for long-running agentic coding and knowledge work. The $5 / $25 rate applies to both Claude Opus 4.8 and Opus 5, and it is half of what Claude Fable 5.1 costs.